**New to Claude Code here. I'd love to talk to it instead of typing everything. Do I have to edit a config file to switch that on?**

You don't have to. Run `/voice` in Claude Code and it writes the `voice` setting for you. That setting is an object that turns on voice dictation and decides how the dictation key behaves. It starts out unset, so dictation is off until you enable it.

Editing by hand works too, in any settings file: user (`~/.claude/settings.json`), project (`.claude/settings.json`), local (`.claude/settings.local.json`), or the managed settings an organization deploys.

```json
{
  "voice": {
    "enabled": true
  }
}
```

One requirement applies either way: voice dictation needs a claude.ai account.